**Spotting incomplete message text in a remote session**

Message text from the Compliance API's Retrieve remote session messages endpoint can be incomplete for several reasons. It may have passed the server limit of about 1 MiB, or Claude Code may have put a placeholder where content was too large to store. Where the session comes back as the user's chat, pieces such as files, pre-edit words or app-added wording may be missing. Each of these cases sets `truncated: true` on the `text` block. The reverse inference fails: `truncated: false` is no guarantee that the assistant received nothing more.